**Packing colored characters into a grid for a Claude Code mod**

Rows of `[character, color]` pairs are easy to write, but the terminal grid element of a Claude Code mod expects its cells as one packed string. The mod supplies its own helper function, here named `cellsOf`, to do the conversion.

```javascript
const DEFAULT_COLOR = 0x01000000
function cellsOf(rows) {
  const numbers = rows.flat().flatMap(([char, color]) => [char.codePointAt(0), color, DEFAULT_COLOR])
  return new Uint8Array(Uint32Array.from(numbers).buffer).toBase64()
}
```

The result goes to the `cells` prop of `Raster`, alongside `key`, `columns`, and `rows`:

```javascript
Raster({
  key: 'grid',
  columns: 3,
  rows: 2,
  cells: cellsOf([
    [['█', 0x2e7d32], ['█', 0xf9a825], ['█', 0xc62828]],
    [['█', 0x2e7d32], ['█', 0x2e7d32], ['█', 0xf9a825]],
  ]),
})
```